**Q: Steps to become a Claude Community Ambassador?**

Start by completing the application, in which you tell Anthropic about your background, your experience, and why you want to build your local Claude Community. Anthropic reviews every application it receives for the Claude Community Ambassadors program, and it invites qualified candidates to interview in a short screening call. Candidates who are accepted sign the Ambassador Agreement, join the program's private Slack with other Ambassadors and the Anthropic team, and start planning their first event.